`require_host_approval=False` is set by the `default_config` of the merchant MCP server in anthropics/commerce-agents, because on Managed Agents the platform's pause on the `always_ask` tool `apply_change` is the approval surface.

```python
require_host_approval=False
```

A config passed to `build_server` has to set the same value, or every apply is held. Whichever way it is set, the provenance and guardrail checks run on every stage and every apply.